**Q: Experienced campus sysadmin, new to Claude for Education. What admin controls should I learn?**

Five administrative features of Claude for Education are worth getting familiar with, and each is covered by an article in the Claude Help Center (support.claude.com):

- **Audit logs:** "How to access audit logs"
- **Seat purchasing and management:** "Purchase and manage seats on Enterprise plans"
- **Custom data retention controls:** "Configure custom data retention controls"
- **User feedback settings:** "Manage user feedback settings"
- **Disabling public projects:** "How can I disable public projects?"

The seats article carries the Enterprise plan name in its title, but it is the one Anthropic points Claude for Education administrators to.